A marketing product has Claude draft landing pages, and its developer is building an eval with the claude-api skill. Her runner drops every generated page into a scratch folder, with nothing tying a file to the reply in which Claude wrote it.

Files that the app produces are output artifacts in the skill's build-eval workflow, and each belongs on the trace turn that produced it. A trace is the per-case transcript file, `traces/<id>_rep<k>.json`. The runner writes the file under the variant directory, such as `baseline`, and adds an attachment to the assistant turn:

```json
{"role":"assistant","content":"...","attachments":[{"kind":"html","ref":"baseline/out/case_3.html"}]}
```

The `ref` is relative to the flow root, `.claude/hillclimb/<flow>/`. Input files are placed differently, on the `results.jsonl` row. In the full viewer, `build-report.mjs`, her attached page is rendered in a sandboxed scrollable iframe. The lite report only links the trace file.